**Weird one: the same prompt activated my Agent Skill on Monday and didn't today, and I changed nothing. How can I test something that flips like that?**

That is expected, since model behavior is nondeterministic and an identical query can trigger a skill on one run and miss it on the next. Measure a rate instead of trusting a single run.

Run every test query several times, with 3 as a reasonable starting point, and calculate its trigger rate: the fraction of runs in which the skill was invoked. Then compare that rate with a threshold, for which 0.5 is a reasonable default. A query that should trigger the skill passes when its rate is above the threshold. A query that should not trigger it passes when its rate is below. Two invocations in three runs would pass a should-trigger query.